Every Claude Code self-hosted runner must be given a credential: the environment secret or, when the orchestrator that autoscales runners spawned it, a single-use work-order JWT. To pass the secret's value directly, set `SELF_HOSTED_RUNNER_ENVIRONMENT_SECRET`; that variable does not take a file path. To have the runner read from a file, pass the path with `--environment-secret-file <path>`. A deprecation notice on stderr comes from using the earlier names, `--pool-secret-file` or `SELF_HOSTED_RUNNER_POOL_SECRET`, which remain functional. On preview-program builds before 2.1.216 those earlier names are the only ones understood. The feature is a public beta for Team and Enterprise plans.